**How do I get users onto a specific branch or tag of my plugin marketplace?**

Tell them to append `#<ref>` to the source when they add the marketplace in Claude Code, where the ref is the name of the branch or tag. To pin a branch or tag called `stable` on a GitHub-hosted marketplace, they run this in a session:

```
/plugin marketplace add your-org/your-marketplace#stable
```

The suffix applies to two kinds of marketplace: those added from GitHub with the `owner/repo` shorthand, and those added by a full git URL. For a git URL, the `#<ref>` goes on the end of the URL in the same way.